A design spec is out of date the moment someone replies in the project channel. Claude Cowork handles this by giving the cross-functional team a single link, which you keep fresh by running the skill again or putting it on a schedule. The feature is publishing the spec as an artifact, requested with wording such as: Publish that spec as an artifact for the squad. Keep a "decisions changed since last version" section at the top.